"The Enterprise AI Transformation Guide for Life Sciences" is a guide published by Anthropic on claude.com, listed as a 35-minute read. It opens with a description of where the industry stands: life sciences organizations are putting frontier AI into the hands of their scientists and their regulatory teams. Anthropic adds in the guide that the early movers among these organizations are seeing "real gains in how quickly they can work."